Priya accepts the risk on the `directory_sync_enabled` security control, which had no attestation before. The record of that step in the Activity Feed of Anthropic's Compliance API identifies her through `email_address`, `user_id`, `ip_address`, and `user_agent`. It also carries an `id` that begins with `activity_`, a `created_at`, an `organization_id`, and an `organization_uuid`. Its `type` is `org_security_control_attestation_updated`. This excerpt shows the actor and the attestation fields:

```json
"actor": {
  "type": "user_actor",
  "email_address": "priya@example.com",
  "user_id": "user_01WxYzAbCdEfGhJkMnPqRsTu",
  "ip_address": "192.0.2.34",
  "user_agent": "Mozilla/5.0..."
},
"control": "directory_sync_enabled",
"action": "attested",
"status": "accepted_risk"
```